**YAML for letting Claude Code streams outlast long thinking**

An administrator who wants Claude Code streams to stay open through long thinking pauses edits the Claude apps gateway's configuration file, `gateway.yaml`. The nesting runs from `managed` to `policies`, then a `match: {}` policy, its `cli` key, and `env`. The number `1800000` appears in quotes, assigned to `CLAUDE_STREAM_IDLE_TIMEOUT_MS`:

```yaml
managed:
  policies:
    - match: {}
      cli:
        env:
          CLAUDE_STREAM_IDLE_TIMEOUT_MS: "1800000"
```

Be careful when no policy delivers settings yet, since the first one disables most MDM and `managed-settings.json` settings by default.